**I thought Claude Desktop's Bedrock model list only took IDs like `us.anthropic.claude-sonnet-5`. We have provisioned throughput, so are we stuck?**

You aren't. In Claude Desktop on 3P with Amazon Bedrock, `inferenceModels` accepts application-inference-profile ARNs and provisioned-throughput ARNs as well as inference-profile IDs.

Pair each ARN with a `labelOverride`, which makes the model picker show a readable name instead of the raw ARN. Also set `behavesAs` to the Claude model behind the ARN, so that `maxEffort` and `defaultModelEffort` apply to the model. With `behavesAs` set, sessions on the ARN also assume that model's context window.